A new paralegal at a furniture maker has to file incoming brand-name memos and wants to know how they are laid out and where to confirm what was actually assessed. Memos from `/ip-legal:clearance`, the trademark first-pass skill in the ip-legal plugin of Anthropic's claude-for-legal repository, follow one template with six headings: Proposed mark, Knockout issues, Similar marks check, Confusion factors (flags for attorney review), Recommended next steps, and Citation verification. Under Proposed mark she will find the exact mark text with any stylization noted, the mark type (word, design or composite), the goods or services, the Nice class numbers with one-line descriptions, and the jurisdictions. The last item there is the confusion test applied, meaning the likelihood-of-confusion framework used: du Pont, Polaroid, Sleekcraft or other, together with the reason it is the right one.